**Removing the signed-in identity**

An administrator of Claude Desktop on third-party (3P) can take the signed-in user's identity, `enduser.id`, out of the app and out of the records sent to the OpenTelemetry collector in one step. The records still name a user afterward, because the operating-system login name continues to arrive in `process.owner` whatever this setting says. A fixed `enduser.id` supplied through `otlpResourceAttributes` survives the change as well. The setting is `endUserAttribution`, and the value that removes the identity is `false`.